# Choosing a file format for each `ant apply` resource

The `ant` CLI command `ant apply` (version 1.30.0 or later) builds Claude API resources from files. A resource file contains the request body you would send to that kind's create endpoint. Every kind except a skill accepts YAML, JSON, or Markdown. In a Markdown file, the frontmatter is the request body and the prose fills the kind's text field, so the choice depends largely on whether you have prose to write.

| Kind | Directory | Usual form | Markdown prose fills |
|---|---|---|---|
| Agent | `agents/` | Markdown | `system` |
| Environment | `environments/` | YAML | `description` |
| Memory store | `memory_stores/` | YAML | `description` |
| Deployment | `deployments/` | Markdown | first message |
| Vault | `vaults/` | YAML | nothing |

**For an environment or memory store,** YAML is the standard form. Markdown is available if you would like to write the `description` as body text.

**For a deployment,** Markdown separates settings from instructions. The frontmatter carries the request body, including a schedule such as this one:

```yaml
schedule:
  type: cron
  expression: "0 3 * * *"
  timezone: America/Los_Angeles
```

The prose under the frontmatter becomes the message that opens each session.

**For a vault,** use YAML with `display_name` and, if needed, `metadata`, which are its only fields. Since no text field exists, `ant apply` refuses a Markdown vault file that has prose. Vault files also require CLI version 1.34.0 or later.

**For a skill,** there is no format to choose. A skill is a directory, conventionally under `skills/`, with a `SKILL.md` at its root whose frontmatter carries fields such as `name` and `description`. The directory is uploaded as a single bundle.